**Q: I'm parsing srt's Windows profile grant results. How do I spot a protected path that's exposed by an entry srt wrote itself?**

Anthropic Sandbox Runtime (srt) lists such a path among the `unprotected` items, and the `profile_exclusion_unprotected` warning names these first. The item carries `protectedExclusion: true` and an `entry` field. An `entry` of `explicit` means the access-list entry sits on the object itself; `inherited` means it is a copy handed down from a directory above that could not be taken off the object. A `staleAllow` item, which is a path that has left the grant and still carries an earlier run's allow that could not be removed, has the same two fields, with `protectedExclusion: false`.